**Checking sync status and managing plugin sources**

To re-sync a repository or catalog that supplies plugins, to switch on automatic sync, or to remove a source, an Owner of a Claude Team or Enterprise organization needs the list of places its plugins come from. That list, with a sync status beside every entry, is the Marketplaces tab or page in Organization settings, at https://claude.ai/admin-settings/skills?tab=marketplaces.